# The Deprecation Timeline for MCP Roots, Sampling and Logging

SEP-2577, a Standards Track proposal for the Model Context Protocol (MCP) created on 2026-04-14 and later marked Final, laid out a staged retirement for three core features. Roots (`roots/list`) gives a server informational guidance about which directories or files it should work on. Sampling (`sampling/createMessage`) lets a server request an LLM completion through the client. Logging (`logging/setLevel`, `notifications/message`) carries log messages from server to client.

The schedule had four stages.

1. **Deprecation.** The features were to be marked deprecated in the next specification release, which the proposal planned for June 2026. This release is the deprecating version, and two of the later rules count from its release date.
2. **Mandatory inclusion.** Every specification version released within one year of the deprecating version's release MUST continue to include all three features, still as deprecated.
3. **Per-version support.** Each version that contains the features supports them for one year after that version's own release. This rule rests on a one-year-per-version support policy that was proposed in a separate SEP.
4. **Optional removal.** A version released more than one year after the deprecating version's release MAY remove the features entirely. The keyword is MAY, so removal became permitted at that point without being required.

Two clocks therefore run at once. The first starts at the deprecating release and decides which new versions have to carry the features. The second starts at each version's own release and decides how long that version supports them. A version released eleven months after the deprecating one must include the features, and its own year of support then ends twenty-three months after the deprecating release.

As a Final SEP, SEP-2577 is a historical record of the accepted design. The current MCP specification and its changelog hold the authoritative requirements.